**Q: 200 cases in my claude-api skill eval. Do I need to click through all of them to be sure `report.html` rendered properly?**

A small sample is enough for catching render bugs. Open the report, and in the full viewer drill into these:

- **Transcripts tab:** at least two examples, checking that turns and tool calls render as separate bubbles and cards.
- **Eval table:** one passing case and one failing case, checking that every declared metric column shows a number instead of a dash.
- **Summary table:** every non-baseline row, when there is more than one variant, checking that each drawer shows a diff and a rationale.

The Summary table is the exception to sampling, because each non-baseline variant has to be opened.